The Managed Agents quickstarts are a set of projects in the `managed-agents/` folder of Anthropic's claude-quickstarts GitHub repository. Each one is a complete, runnable app that pairs Claude Managed Agents with a real product surface, such as a browser chat, Slack, Linear or Sentry. The folder's README defines Claude Managed Agents as "agents Anthropic runs for you, with server-side sessions, sandboxed tools, and an event stream your app consumes."